**How do I hand my tool's output back to a Managed Agents session in Python?**

*My agent asked for my `run_tests` tool and I ran it locally. Where does the output go?*

Send it to the session as an event. In Claude Managed Agents, a custom tool is one whose calls your own client executes, and the Python SDK returns the output through the beta `sessions.events.send` method with a `user.custom_tool_result` event:

```python
client.beta.sessions.events.send(
    session_id=session.id,
    events=[
        {
            "type": "user.custom_tool_result",
            "custom_tool_use_id": "sevt_abc123",
            "content": [{"type": "text", "text": "All 42 tests passed."}],
        }
    ],
)
```

Replace `sevt_abc123` with the ID of the `agent.custom_tool_use` event that you are answering, and put your tool's output in the text block. The `events` argument is a list, even when you send a single result.